**A beta feature that's active without being enabled**

Even if nobody on your team switched anything on, a self-hosted Claude Managed Agents server can execute scripts from agents, and the place where they execute is the server. This is default behavior, and it comes from a beta feature. Treat it as an explicit choice when you check the features that your agents use: either keep it or turn it off. The feature's name is dynamic workflows.